**Q: I've always assumed the Anthropic TypeScript SDK gives you no structured way to tell API errors apart, so I match on message strings. Is that still the best I can do?**

No. Version 1.5.0 of the Anthropic TypeScript SDK, released on 2026-11-04, added client error classes for HTTP statuses and for API error codes. It also put three new members on `APIError`: `apiMessage`, `errorCode` and `details`. On 1.5.0 or later you can branch on the error class or read `errorCode` instead of parsing text.

The same release added error details types and new error type values on the API side, so review any code that assumes a fixed list of error types.